Elena has three local tool servers at her design studio and edits a hard-coded path in her script each time she wants to chat with a different one.

The Python client from the MCP (Model Context Protocol) client tutorial, 2026-07-28 version, takes the server's start command on the command line instead. It accepts any command that starts a stdio server (one that talks over standard input and output), followed by that command's arguments:

```bash
uv run client.py <server_command> [args...]
```

`main()` hands everything after the script name, `sys.argv[1:]`, to `connect_to_server`, and the server is launched as a subprocess. If Elena gives no server command, the client prints the usage message to standard error and exits with status 1.

```python
if len(sys.argv) < 2:
    print("Usage: uv run client.py <server_command> [args...]", file=sys.stderr)
    sys.exit(1)

client = MCPClient()
try:
    await client.connect_to_server(sys.argv[1:])
finally:
    await client.cleanup()
```